**Making a first attempt earn its way to the next step**

A first attempt at a task can contain mistakes, and so can the fixes made to it. Skill authors on Claude Platform handle both by writing instructions in which Claude tests its result with a validator, corrects each reported error, and then tests once more, stopping only when the check is clean. An Agent Skill, meaning instructions that Claude reads when they become relevant, gives greatly better output when written this way. The repeated cycle of validating and fixing is called a feedback loop.